**No Connect tokens section, or a new release in hand**

Any one of three signs on a Claude Enterprise MCP tunnel's claude.ai page changes where you begin: **Connect tokens** is missing, a **Beta token** is shown, or a **Beta** badge is shown. Such a tunnel is a research preview tunnel, so read "Upgrading from research preview" before you deploy a change. A new release also needs earlier work, namely verification and preparation, and that happens in the "Upgrade to a new release" procedure.